**Q: I assume `internal` under `transcripts_storage` means the transcript copies are put in Anthropic's own storage, the way it works for `safeguards_storage`. Is that so?**

No, the two differ. In the Anthropic Terraform provider's `anthropic_beta_workspaces` data source, `transcripts_storage` concerns copies of a Workspace's transcripts and its cases, which are Anthropic's safety findings about those transcripts. There, `internal` means no External Storage, so no copies are made. Under `external`, the copies go to the External Storage that `external_storage_id` names.

For `safeguards_storage`, which covers data that Anthropic's safeguards systems retain, `internal` also means no External Storage, but that data goes to Anthropic's storage or, on a cloud provider's platform, to that provider's storage. For either attribute, a recent change may not have taken effect yet.